When CI keeps passing but fewer tests are being run, the situation counts as an incident about test coverage. That is the takeaway written at the end of a made-up incident thread in the anthropics/oncall-kit repository, in these words: "a green pipeline with a shrinking executed-test set is a coverage incident, not a quiet day." The line comes from INC-2005, a test fixture of Anthropic's On-Call Kit labeled as fictional, in which a skip-filter change had stopped some tests from running.